A support analyst, Tomasz, sorts hundreds of customer comments into themes by hand in a spreadsheet. He wanted a published example of a team that let a language model do the sorting without losing track of the evidence.

The Anthropic Education Report "How people check Claude's work" (September 2026) describes such a method. Thematic coding, the work of labeling interview material by recurring theme, was done by an LLM, which coded the full corpus of Claude Academy interviews against the research questions. The exact list of transcripts behind every theme was retained for audit. The survey module was handled differently: it was parsed deterministically, by rules.

Tomasz should note that the report lists LLM-assisted coding among its limitations, and that a human also reviewed at least 10% of every theme.